**Thread-scoped previews**

Live previews, the partial text streamed during generation when a client passes `event_deltas[]`, are thread-scoped in Claude Managed Agents (beta) multiagent sessions. A child thread's previews are delivered on that child's stream alone and are never cross-posted to the session-level stream. The session-level stream previews only the primary thread, where the coordinator runs. No parameter changes this, so watching a subagent live requires opening its thread stream.